Microsoft Foundry supports OpenTelemetry tracing in the Anthropic SDK for one API, the Messages API. The status there is Available, and it applies to all models. With this feature, the SDK emits a span in your application for each request that it sends. Managed Agents is absent from the APIs listed for Microsoft Foundry. The platforms that do list it for SDK tracing are the Claude API, Claude Platform on AWS, and Claude Models on Google Cloud (Anthropic managed).